**Recompressing a screenshot that Claude has already seen**

To shrink its requests, an agent re-encodes an earlier screenshot at lower resolution and resends the history. That edit makes every thinking block after the screenshot invalid, and blanking or cutting down an old tool result in application code has the same effect. The safe order is to downscale the picture, or shorten the result, when it is produced, send that version the first time, and resend it unchanged. This constraint applies to Claude models with preserved thinking, where altered history fails the prefix check.